Mirela maintains an MCP gateway that logs what each connected server can do. She wants to add a column showing which servers let an agent watch for things like new incidents, and her first idea is to look for a top-level capability flag with a guessable name.

The Model Context Protocol's Events extension doesn't use such a flag. SEP-3415, the proposal that defines it (created 2026-10-05, status Final, for protocol revision `2026-07-28` and later), declares Events through Extension Negotiation. The identifier `io.modelcontextprotocol/events` appears as a key inside the `extensions` field of capabilities, and its value is the extension's settings object:

```jsonc
"capabilities": {
  "extensions": {
    "io.modelcontextprotocol/events": {}
  }
}
```

Mirela's gateway should check `extensions` for that exact key. SEP-3415 records the design as accepted, so later protocol changes appear in the current MCP specification.